**When the text to scrub is still a memory's latest version**

Suppose the content to be erased sits in the newest version of a memory that still exists in a Claude Managed Agents memory store (beta). The order of steps matters here. First update the memory so that a newer version takes its place, or delete the memory altogether. Only then can the earlier version be scrubbed, since redaction is unavailable for a live memory's current head version.